**Q: A number in a finished Claude Cowork deliverable looks off. How do I trace it?**

The record of the run stays in the conversation. You can scroll back through the steps Claude listed as it worked, including the files it read and the tools it used, and you can expand its thinking to see the reasoning behind a decision. A direct question works too: ask "Where did this figure come from?" and Claude will point you to where it originated.

Anthropic's July 16, 2026 guide to Claude Fable 5 in Claude Cowork advises reviewing finished work the way you would review a colleague's, which means opening the files Claude produced and reading them.